**How to Change the Infrastructure of the Long-Horizon Coding Agent Demo**

These steps apply to the AWS CDK code in the `infrastructure` directory of riv2025-long-horizon-coding-agent-demo, Anthropic's repository for the AWS re:Invent 2025 demo. The repository is archived and no longer reviews pull requests, so the workflow is useful mainly for an adapted copy.

1. Run `npm run build` to compile the TypeScript.
2. Run `cdk diff` to preview the changes against the deployed stack.
3. Test in the dev environment first.
4. Document any new resources and outputs.
5. Update the cost estimates.

While editing, follow the seven best practices that the infrastructure README sets out. Put configuration in CDK context variables (the values passed with `-c`) and avoid hardcoded values. Tag all resources with Project and Environment. Enable removal protection, the RETAIN policy, for production EFS storage and the ECR image repository. Keep API keys in Secrets Manager and never hardcode them. Turn on Container Insights for detailed metrics, set up alarms to monitor resource utilization, and pin the CDK version in `package.json`.

When a stack update fails, look at the CloudFormation events for the stack, then roll back if that is needed:

```bash
aws cloudformation describe-stack-events \
  --stack-name claude-code-dev

aws cloudformation rollback-stack \
  --stack-name claude-code-dev
```

The name `claude-code-dev` matches the default `projectName` (`claude-code`) and the default `environment` (`dev`).